An in-house lawyer looking for the written analysis of a subpoena served on the company will find it in `triage.md`, stored under the plugin's `inbound` directory:

```
~/.claude/plugins/config/claude-for-legal/litigation-legal/inbound/[slug]/triage.md
```

Here `[slug]` stands for the short name given to that subpoena. At the top sits a work-product header that depends on the user's role and is drawn from the config's `## Outputs` heading. Producing this file is Step 8 in the workflow of subpoena-triage, a skill in Anthropic's claude-for-legal litigation-legal plugin.